**Briefing: a Code with Claude session on a research assistant planned in a custom language**

Among the Code with Claude sessions listed on claude.com under the London "ldn-ext" group is one titled "Making agentic workflows trustworthy and verifiable with a custom DSL." DSL stands for domain-specific language, meaning a programming language made for one kind of job rather than for general use. The listing includes a recording to watch.

**Subject.** The session covered the system design of an agentic research assistant. Its listing describes the assistant as built unconventionally.

**Architecture.** The assistant divides its work among three parts:

1. One component outputs a plan, written in a custom programming language that is Turing-incomplete.
2. A second component interprets that plan.
3. A "quiver of models" executes the concrete tasks.

A language is Turing-complete when it can express any computation that a general-purpose computer can carry out. A Turing-incomplete language falls short of that and can express only a narrower range of programs. The custom DSL named in the session title corresponds to this planning language.

**Framing.** The session tied the design to the principles of the company behind the assistant. In the listing's words, it treated "architectural choices as concrete instantiations of company values." An instantiation is a specific, working case of something abstract, so the claim is that the company's values take a definite form in the way the assistant is put together.